An interrupted apply, meaning a `terraform apply` run that stops before it finishes, needs the same follow-up as a failed create under the Anthropic Terraform provider (`anthropics/anthropic`). An object from that run might already exist while Terraform state lacks any record of it. Check for such objects before applying again and import any that exist; otherwise the next apply can produce a duplicate or fail.